Tool calls and tool results cannot be previewed on a Claude Managed Agents stream, and asking for them is an error. A client that requests a live preview (early events sent during generation) of `agent.tool_result`, for instance, gets a 400 back. So does a client whose request piles up over 100 values. Only assistant text and the thinking signal are eligible, which means `agent.message` and `agent.thinking` make up the entire set of values accepted by the `event_deltas[]` query parameter.